Tomás is editing server code and would like the API in its own terminal, reloading as he saves, with each web app started separately. For the ACME retail example in Anthropic's anthropics/commerce-agents repository, he can skip the one-command demo script and launch the pieces by hand.

First he runs `npm ci` inside `examples/`, which installs the npm workspace that contains the web apps. Then he starts the three processes:

```bash
uvicorn retail.api.main:app --app-dir examples --reload --port 8000
(cd examples/retail/storefront-web && npm run dev)     # :3000
(cd examples/retail/merchant-web && npm run dev)       # :3100
```

The `uvicorn` line serves the API on port 8000. Running `npm run dev` in `examples/retail/storefront-web` serves the shopper storefront on port 3000, and the same command in `examples/retail/merchant-web` serves the merchant portal on port 3100.